**I'd like to stress-test our Claude apps gateway without sending thousands of real requests to the model provider. Is there a dry-run option?**

Yes, the `load_test_mode` block in `gateway.yaml`, which needs Claude Code v2.1.282 or later on the gateway server. With it on, the gateway builds and signs every provider request normally, throws it away unsent, and streams a canned reply through its usual response path. That reply is filler text whose first sentence says it is canned.

Never enable it on a gateway that developers use: all requests receive the filler and no model is called. Two signs show the mode is active. The gateway logs a `load_test_mode is on` warning at boot, and each `inference` audit event carries `load_test: true`.